A screenplay-feedback tool exports its Claude traces through a reverse proxy. The export begins failing with status 413, a number that matches none of the login, path, or overload cases in the developer's notes.

For OpenTelemetry delivery from the Claude API, a 4xx status other than 401, 403, 404, 408, or 429 likely means that the endpoint refused the request, for example because of its size or format. The status appears on hovering over **Failing** in the **Delivery** column of the Claude Console. The developer should check what the proxy and collector accept. The endpoint must speak OTLP/HTTP with protobuf encoding.

The API doesn't retry these failures later. One related behavior applies to compression: requests are gzip-compressed, and if the endpoint answers a compressed request with `400`, `406`, `415`, or `422`, the API resends the same spans right away without compression.